# Questions and answers: easily misread fields in agent proxy activities

These questions concern Claude Code agent proxy activities returned by the Compliance API at `GET /v1/compliance/activities`.

**A `ccr_agent_proxy_network_events_listed` activity exists. Did the export succeed?**
Not necessarily. The activity records that a Claude Code network activity export was accessed for a given hour. Read `failed`, which is true when the export request did not complete successfully. The exported hour is in `hour`, a date-time value in UTC. That field is optional, so a parser should accept a missing or null value.

**A new destination has no `client_tls_credential_id`. Is the record incomplete?**
No. A destination is a server to which a rule can send a session's allowed outbound requests. In `ccr_agent_proxy_destination_created`, this optional field names the managed credential, such as "apc_01HX...", that is presented as the client certificate when connecting. It is unset when none is presented.

**Does `custom_ca_configured` describe that client certificate?**
It describes the other side of the connection. The boolean tells whether a certificate authority bundle is configured on the destination for checking the destination's server certificate.

**A profile deletion shows `deleted_credential_count` of 0. Did the profile have no credentials?**
That depends on `deleted_credentials_unknown`. Deleting an agent proxy profile (a reusable bundle of access policy) also deletes its attached credentials, and `ccr_agent_proxy_profile_deleted` counts them on a best-effort basis. When `deleted_credentials_unknown` is true, the count could not be determined, and the deletion may have destroyed credentials despite the 0. A report should show "unknown" for that case.